A Zoom Contact Center customer disconnecting gives Zoom RTMS stop reason 21, `STOP_BC_CUSTOMER_DISCONNECTED`, and an agent disconnecting gives 22, `STOP_BC_AGENT_DISCONNECTED`. If the ZCC (Zoom Contact Center) Voice API triggers the stop, the code is 25, `STOP_BC_MANUAL_API_TRIGGERED`. A queue without streaming support yields 26, `STOP_BC_STREAMING_NOT_SUPPORTED`. The Zoom plugin's `rtms` skill in the anthropics/knowledge-work-plugins repository defines these four codes as members of `RTMS_STOP_REASON`.